The internal AI enablement hub for HubSpot's blog team was built by Tim B., Principal AI Technical Specialist, and offers walkthroughs, prompt frameworks, Loom tutorials and a polished UI. He made it as a Claude artifact on HubSpot's enterprise plan, gated to HubSpot by default, using skills he built and iterated on in a single Claude Cowork session. He said this kind of project normally takes weeks of wrangling across HubSpot's scattered doc infrastructure, whereas the full V1 took about 3 hours.